"Let's just plug in our own key, see what breaks, and undo it if we have to," says a developer working on a brewery's batch-log summarizer. Trial and error suits most settings, but it fits this one badly.

A customer-managed key on Claude Platform is a key that the customer holds in AWS KMS, Google Cloud KMS or Azure Key Vault and that Anthropic uses to encrypt the customer's data. It turns off some features, and attaching it to a workspace is permanent. Anthropic therefore recommends reading three parts of the customer-managed encryption keys guide first:

* What changes with a key: the features it turns off.
* What a key covers: what it encrypts.
* What revoking a key means: the effect of revoking or disabling it.

Deleting the key can't be undone, so the experiment must never end that way.